**Moved Claude Science chats**

A chat moved from the standalone Claude Science app into Claude can be continued from the point where it stopped. The exception is an organization that uses Claude Science in Cowork only, where moved chats can't be continued. Length affects the display: a very long chat shows its first and newest messages, and the full text is stored as a file in the project. Any chat that can't be added as a chat comes over as a text file in its project.